**Keeping a key pressed for a set time**

When a key or key combination has to stay down for a stated length of time, the Claude Messages API's `computer` toolset has a dedicated action. There is no separate notation to learn for it, because it shares its key syntax with the `key` action. The parameters travel in a `ComputerHoldKeyInput`, wrapped in a `ComputerHoldKeyToolUseBlock`, and the action is called `hold_key`. This input holds the Down key for two seconds:

```json
{ "text": "Down", "duration": 2 }
```